**Q: We snapshot-test the request bodies our Go and Java services send to the Claude API. Will the new per-role message types change those snapshots?**

In one case only. Splitting `MessageParam` into user, assistant and system types doesn't alter the JSON that the Go SDK v2 or the Java SDK v3 sends, with a single exception: the order of the keys in a beta system message. In Java v3, such a message now has `role` before `content`.

A test that compares raw JSON strings and includes a beta system message may therefore need a new snapshot. The fields and values are the same as before. If you also record headers, note that these versions send `anthropic-version: 2026-10-21` rather than `2023-06-01`.